An invitation, a proposal, or a piece of marketing material can begin from a template that is found during a Claude conversation. Personalizing the text, replacing or resizing images, changing colors, and refining the design in a live editor are all part of the same capability. The Claude marketplace listing names it "Create and customize designs" and attributes it to the plugin Adobe for Claude.